An administrator at a university wants add-on usage for one department and is unsure which identifier to pass. A lecturer also moved departments mid-afternoon on the day in question.

On the Claude API's beta Get Plugin Usage endpoint, `GET /v1/organizations/analytics/plugins`, each `filter[]` dimension has its own value form. `rbac_group_id` takes either the tagged id (`rbac_group_...`, as emitted in responses and by the spend-limits API) or a bare group UUID. It matches users who held the group at any point during each covered UTC day, so the lecturer is included for that day. `user_id` takes a tagged user id (`user_...`) as emitted in responses. `plugin_name` matches case-insensitively, so capitalization in the name does not matter.

```
GET /v1/organizations/analytics/plugins?date=2026-03-09&filter[]=rbac_group_id:{id}
```